After onboarding, a Team or Enterprise plan user may want Claude's organization search to cover another tool, or to leave one out. Adding a tool starts in the Instructions section of the project, where clicking "Connect" opens a modal that asks for access to the listed tools and connectors. Switching an individual connector on or off happens elsewhere, and the adjustment takes effect for new conversations in the project. For that, open the enterprise search project and click "Search and tools" at the lower left.